**`tool_result` arrays: one `search_result` sets the type for all**

`tool_result` is the Claude API block that carries a custom tool's output back to Claude. As soon as its content array holds a `search_result` (citable text with a source and title), every other entry must be a `search_result` too, or the API returns a validation error. User messages have no such restriction. Supporting text belongs inside one result's own `content` array, where Claude can cite it as well.

```json
{
  "type": "tool_result",
  "tool_use_id": "toolu_01A09q90qw90lq917835lq9",
  "content": [
    {
      "type": "search_result",
      "source": "https://docs.company.com/shipping",
      "title": "Shipping Rates",
      "content": [
        { "type": "text", "text": "Standard delivery takes five days." },
        { "type": "text", "text": "Note: these rates cover domestic orders only." }
      ],
      "citations": { "enabled": true }
    }
  ]
}
```